**`$rankFusion` version requirement in the Claude Managed Agents MongoDB example**

`$rankFusion` is MongoDB's native aggregation stage for hybrid search, which merges vector and full-text rankings. It requires MongoDB 8.0 or later. The Claude Cookbook's MongoDB Atlas example for Claude Managed Agents relies on it, so the Python notebook reads the server version and tests it with `supports_rank_fusion(version)`. As of June 22, 2026, every current Atlas cluster ran 8.0 or later, the free M0 tier included. The check therefore fails only when the `MONGO_URI` connection string points at an older self-hosted server.

```python
version = server_version(coll)
assert supports_rank_fusion(version)
```